`session.budget_reached` tells a webhook subscriber that a Claude Managed Agents session (beta) has hit its budget and paused. Each budget value you set can trigger it no more than once. Setting a different budget re-arms the event, so it can fire again for the new value. A budget's amount is expressed in cents, which makes "500" equal to $5.